**I'd like to peek at Claude's first move in Ruby and then let the rest run unattended. What does that look like?**

Step the beta tool runner once with `next_message`, then hand the remainder to `run_until_finished`. In this example for Anthropic's Ruby SDK, `GetWeather` is your own tool class.

```ruby
runner = client.beta.messages.tool_runner(
  model: Anthropic::Model::CLAUDE_OPUS_5_6,
  max_tokens: 1024,
  max_iterations: 10,
  tools: [GetWeather.new],
  messages: [{role: "user", content: "What's the weather in San Francisco?"}]
)

message = runner.next_message
puts message.content

runner.run_until_finished
```

Be aware of the timing. Once `next_message` has returned, the assistant message and the tool result for that turn already sit in `runner.params[:messages]`. You are looking at a completed turn, and there is nothing to append for it yourself.